Vladislav Tankov, AI Director at JetBrains, pointed to customer demand as validation of the company's decision to adopt Claude in Amazon Bedrock. In Anthropic's JetBrains case study he said, "Our customers actively requested Claude integration in our AI assistant—some contacted our technical leads directly through LinkedIn." JetBrains makes integrated development environments and the Junie coding agent.